Asking an AI system to review a long contract creates two pressures at once: the text strains what the model can attend to (working memory), and the content reaches beyond what it knows (knowledge). A vague creative brief does something similar, giving weak control through instructions (steerability) just as next-token prediction reaches for whatever sounds plausible. Cases like these show how the four properties collide, a topic that closes Claude Academy's course "AI capabilities and limitations".